**Q: On a fresh machine I ran `ant` 2.17.0 with `--profile work` before logging in to that profile. I figured my exported API key would cover it, but the request failed. Bug?**

That's the intended behavior. From version 2.17.0 of the Anthropic CLI (`ant`), a request with `--profile <name>` fails when the profile doesn't exist or isn't logged in. Your exported key can't rescue it, because the flag also makes the request ignore `ANTHROPIC_API_KEY`, `ANTHROPIC_AUTH_TOKEN` and `ANTHROPIC_BASE_URL`. The one exception is a credential passed with `--api-key-stdin` or `--auth-token-stdin`, in which case the missing profile doesn't cause the failure. Your options are to log in to the `work` profile, supply a credential through one of those stdin flags, or drop `--profile` so the exported key applies.